**Q: Five people created accounts with my link during the Claude 4 Invite Contest, but only three ever chatted with Claude. That was five entries, right?**

No, it would have been three. In the Claude 4 Invite Contest, an entry in the drawing for four months of the Max plan required two things from the person you referred: signing up for Claude through your referral link, and sending at least one message to Claude. A sign-up with no message earned nothing.

The people also had to be unique new users, and each qualifying person was worth exactly one entry. Assuming your three active friends were all new to Claude, they gave you three entries, and the two silent accounts gave you none.